**Requests for background removal, cutouts and transparent PNGs**

Three kinds of request are named as occasions for one component of a Claude marketplace plugin: a person asking to have the background taken out of a photo or image, asking for a cutout, or asking for a subject as a transparent PNG. In each case, the component's description states that the output arrives as a finished file, delivered with Background Remover by MegaScenes. That component is `background-remover`, part of the Background Remover plugin.